The Claude Enterprise seat fee, on usage-based plans, gives each person access to Claude on web, desktop and mobile, along with Claude Code and Cowork. It includes no usage. Every token that the team consumes is billed separately at standard API rates, and the current price for each model is listed on Anthropic's API pricing page.